A freelance technology writer is preparing an article about one Claude model and wants to see everything the Anthropic DevRel team has shared of what was demonstrated when that model came out. He has cloned anthropics/claude-code-playground from GitHub and needs to know where to look.

Launch demos, meaning the demos shown at model launches, are filed in that repository by model first and by demo second. The path pattern is:

```
launch-demos/<model>/<demo-name>/
```

The first level under `launch-demos/` is a folder for the model, and each demo has its own named folder inside it. The writer therefore opens the folder for the model he is covering and finds its demos grouped together. If a colleague sends him only a demo's path, the segment after `launch-demos/` tells him which model the demo belongs to.